A tax-estimate walkthrough for freelancers returns Claude's thinking blocks with each request. When a summary of older chat finishes on a worker thread, the app parks it and applies it "at a quiet moment", several turns later.

Background compaction on the Claude API (beta header `compact-2026-09-04`, select models) asks for prompter use. The swapped history should go out on the first request after the compaction block arrives, so that thinking Claude produced while the summary was being written stays valid. In Python, check at the top of every turn, before appending the user's message:

```python
if pending is not None and pending.done():
    swap_in(history, pending.result(), sent)
    pending = None

history.append({"role": "user", "content": question})
```

`pending` is the compaction request's future, and `swap_in` replaces the first `sent` messages when `stop_reason` is `"compaction"`. On models with preserved thinking, the conditions for kept thinking must also hold.